**Locating SharePoint content with Claude Desktop**

Finding a SharePoint site through the local Microsoft 365 connector works only in Claude Desktop 19.39161.0 or later, where the tool for it is `sharepoint_find_site`. To discover a site's lists and its pages library, and then read a list's items, Claude uses `sharepoint_get_lists` and `sharepoint_get_list_items`. For a search across SharePoint and OneDrive, the connector offers two tools, named `sharepoint_search` and `sharepoint_folder_search`.